**Scope of `user-profiles-billing-2026-10-01`**

`user-profiles-billing-2026-10-01` is the beta header value for Linked billing on the Claude API, and its scope is narrow. Only requests that send `billing_policy` need it. A request with no `billing_policy` doesn't require the header. Linked billing is the beta feature in which a customer approves a developer's OAuth app so that Claude API requests can be billed to the customer's Claude organization.